Claude Code 2.1.359 became the version that SSH hosts need with Claude Desktop v20.24353.0, released 2027-01-05. Administrators who install Claude Code on their SSH hosts themselves had to add 2.1.359 before computers updated to that desktop release. Until it was added, Code sessions on those hosts might not start.